A beekeeping advisor app follows a hive through a whole season in one conversation with Claude. Its developer wrote a trimming routine that deletes old reasoning from the history, copying what she guessed every Claude model would discard anyway.

That guess can't hold for all models. On Claude Platform, reasoning comes back in thinking blocks, and the model in use decides which blocks from earlier turns are kept. Retention differs from one Claude model to another, so she checks Anthropic's reference on thinking context and caching for each model the app calls.

The routine is also risky. Editing, reordering or dropping a thinking block from a run of blocks causes a 400 `invalid_request_error`, and this applies to any assistant turn even though the error text says `latest`. She removes the routine and sends every assistant turn back exactly as it came, `redacted_thinking` blocks included.